Cognition received early access to a new Claude model, whose version Anthropic's Problem Solvers page does not name, and co-founder and CEO Scott Wu ran it against the company's toughest benchmark. It held up, and the partnership with Anthropic deepened after that. Wu said: "The models Anthropic built have been pretty clearly ahead of the curve. Engineers are going three, five times faster — and just shipping so much more."